**Q: A colleague told me Intercom's Fin resolves 86% of support queries on average as soon as you turn it on. Is that right?**

No, that mixes up two figures from Anthropic's case study on Intercom. Fin is Intercom's Claude-powered AI agent for customer support. The 86% figure is an upper bound: the case study says Fin resolved up to 86% of a customer's support volume with human-quality, personalized responses. The out-of-the-box number is lower. Fin achieved a 51% average resolution rate before any customization or tuning. So 51% describes the average starting point across Intercom's customers, while 86% is the top rate the case study reports.